**I saw a Code with Claude session listed about memory and dreaming. What is it about, and is it relevant if I'm building agents?**

It is relevant if you build on Claude Managed Agents. The Code with Claude session on memory and dreaming takes as its subject how those two things, memory and dreaming, turn Claude Managed Agents into self-learning systems. According to its description, the session walks through design considerations for memory architectures, so it addresses how an agent's memory is designed. It also covers dreaming, which it presents as verifying and enriching memory between sessions. The phrase "self-learning systems" is the session's own framing of what memory and dreaming produce together.